Lucía's dashboard asked a vendor's server to report changes to tools and to prompts. Tool updates come through, yet the prompt panel has stayed stale for a week with no error anywhere.

The answer sits in a message her client ignores. In the Model Context Protocol (MCP), version 2026-07-28, a server answers `subscriptions/listen` first with `notifications/subscriptions/acknowledged`. Its `notifications` field reflects the subset of the requested filter that the server agreed to honor, and types the server does not support are omitted. Lucía requested `toolsListChanged` and `promptsListChanged` and received:

```json
{
  "jsonrpc": "2.0",
  "method": "notifications/subscriptions/acknowledged",
  "params": {
    "_meta": {
      "io.modelcontextprotocol/subscriptionId": 1
    },
    "notifications": {
      "toolsListChanged": true
    }
  }
}
```

A client SHOULD check the acknowledged filter against what it requested and handle unsupported types gracefully. Lucía adds that comparison, and her panel now says that live prompt updates are unavailable.